Buyers at a garden supply wholesaler each want their own table-style view of the product catalog, with different columns showing and the views in a sensible order. Nadia, who supports the team, asks whether Claude can set these up through the catalog plugin.

The Merchkit plugin for Claude includes five grid view tools:

- create_grid_view
- get_grid_view
- list_grid_views
- reorder_grid_views
- set_grid_view_column_visibility

As the names indicate, they cover creating a grid view, fetching one, listing them, changing their order, and setting which columns are visible. Nadia could connect Merchkit to Claude and ask for a new grid view for a buyer, then ask to hide columns that buyer does not need. Merchkit's Claude marketplace listing says every write tool previews the exact change and writes nothing until she confirms.